Creating, updating and deleting shapes are the actions named by three tools of a diagramming plugin on the Claude marketplace: `create_shapes`, `update_shapes` and `delete_shapes`. Two further tool names refer to reading and saving a checkpoint, `read_checkpoint` and `save_checkpoint`, and `diagram_drawing_read_me` brings the total to six. This set of tools appears on the listing for tldraw, at claude.com/marketplace/plugins/tldraw.